A quote has to state which drawing revision it is priced to, so two situations must be raised with the customer. One is a revision absent from both the drawing and the request for quotation (RFQ), which should have come from the title block. The other is a hint of a pending change, such as "engineering mentioned a possible change to the port thread", logged as a risk to the quoted revision and citing the customer's own words. Each is entered in the missing register of unstated fields and added to the questions by the customer-inquiry-intake skill in Anthropic's Claude for Manufacturing plugin.